Mateo's inventory widget, written in plain TypeScript, crashes when a user flips Claude between light and dark, because his handler expects colors and fonts in every message.

In an MCP App, `hostcontextchanged` updates carry only the fields that changed. The pattern with `@modelcontextprotocol/ext-apps` is one function that applies each field only when present, used for both updates and the initial context:

```ts
import {
  App,
  applyDocumentTheme,
  applyHostFonts,
  applyHostStyleVariables,
  type McpUiHostContext,
} from "@modelcontextprotocol/ext-apps";

function applyHostContext(ctx: Partial<McpUiHostContext>) {
  if (ctx.theme) applyDocumentTheme(ctx.theme);
  if (ctx.styles?.variables) applyHostStyleVariables(ctx.styles.variables);
  if (ctx.styles?.css?.fonts) applyHostFonts(ctx.styles.css.fonts);
}

const app = new App({ name: "my-app", version: "1.0.0" });

app.addEventListener("hostcontextchanged", (changed) => applyHostContext(changed));

await app.connect();
const initial = app.getHostContext();
if (initial) applyHostContext(initial);
```

The listener is registered before `connect()` so that no early update is missed, and `getHostContext()` is read after `connect()` resolves.